Before assigning work, Leila, a product manager at a travel agency, wants to explain to two junior developers what happens between a staff member typing a command in Zoom and the bot's reply appearing.

The Team Chat samples reference in the Zoom plugin for Claude describes a chatbot lifecycle common to all the official samples it analyzes. It has seven steps:

1. A user acts through a slash command, button click or message.
2. Zoom sends a webhook, an HTTP request, to the Bot Endpoint URL.
3. The server verifies the signature.
4. The server responds 200 immediately.
5. The server processes the request asynchronously.
6. The server calls external APIs if needed.
7. The server sends a chatbot message back to Zoom.

Leila can point out that the 200 in step 4 is only an acknowledgment. The user's actual answer travels separately, as the message in step 7.